Hundreds of recorded seminars sit in cloud storage at the university library where Joaquín works as a media technician. He wants to hand them over for transcription as a job, without uploading each one by hand, and he needs to know what such a job must contain.

For Zoom Scribe, that is batch mode, the asynchronous mode submitted with `POST /jobs`. The Scribe skill in the partner-built Zoom plugin says a batch request requires three fields: `input`, `output` and `config`. It supports three input modes, named `SINGLE`, `PREFIX` and `MANIFEST`, and Joaquín picks one of them for his job.

On storage, the skill notes that the provider currently surfaced in the OpenAPI is `S3`. After submitting, he follows the job through status checks or a webhook.